**Does Legacy ZDR coverage follow us from Opus to Fable?**

*Our organization has a legacy zero data retention arrangement and calls Claude Opus 4.8 and Claude Opus 5 under it without trouble. Surely a newer model like Claude Fable 5.2 is covered too?*

It isn't by default. Those two Claude Opus models are available under Legacy ZDR, but Claude Fable 5.2 requires 30-day data retention and is offered under Legacy ZDR only when Anthropic expressly authorizes it. On the Claude API, a Claude Fable 5.2 request from an organization or workspace lacking 30-day retention fails with a 400 `invalid_request_error`.

Settle this ahead of any other migration work, whichever of the two models you are leaving: either enable 30-day retention for the workspace, or ask your Anthropic account team to confirm eligibility.